A craft brewery directory submits 900 tasting-note requests to Claude in one bulk call, and the call comes back with no tasting notes in it. The developer inspects the returned value, finds no generated text, and suspects that the job was dropped.

This is the normal behavior of the Message Batches API, where processing is asynchronous. In the Anthropic Python SDK, `client.messages.batches.create(...)` returns a batch object that describes the job, not the model's answers.

```python
import anthropic

client = anthropic.Anthropic()

# requests is the prepared list of Request entries
message_batch = client.messages.batches.create(requests=requests)

print(f"Batch ID: {message_batch.id}")
print(f"Status: {message_batch.processing_status}")
```

Two fields matter right away. `processing_status` tells where the batch stands, and `id` is the handle for what follows: it is passed to `client.messages.batches.retrieve` to check progress and to `client.messages.batches.results` to read the notes once the status is `"ended"`.